Pedro Tabacof, Staff Machine Learning Scientist at Intercom, made a forecast about Fin, the company's Claude-powered AI agent, in Anthropic's Intercom case study. Speaking of Fin's ability to take actions for customers, he said: "This capability to handle complex workflows autonomously will take us from 50% average resolution rates to potentially 80 or 90%." The 80 or 90% range is his projection of a potential future average, not a measured result.